**Q: Does Claude's Coursera connector only find full courses? I rarely have time for anything that long, so I'm guessing it won't help me much.**

No, full courses are only one of the things it finds. The Coursera connector for Claude lets users discover five kinds of learning content from within a Claude conversation: courses, short videos, hands-on projects, learning paths and certificates. Someone short on time could ask for a short video on a topic, while someone who learns by doing could look for a hands-on project. The content comes from the organization's Coursera catalog, which the connector integrates with Claude, and the connector's marketplace listing on claude.com describes the discovery as instant.